Anthropic's guide to Claude for the legal industry names five forms in which lawyers can work with Claude. Claude Chat is the conversational app at Claude.ai. Claude Cowork is a desktop application for multi-step matters across files and apps. Claude for Microsoft 365 brings Claude into Word, Outlook, Excel and PowerPoint and connects it to other Microsoft content. The Claude Platform is the API for building custom applications, and Claude Managed Agents runs custom agents as a service hosted by Anthropic.